**Q: Running Claude Code self-hosted runners. Do I have to restart to rotate the secret? And how do I see why a runner stopped polling?**

No restart is needed as of Claude Code 2.1.347 (December 14, 2026). That release added secret rotation without a restart: the orchestrator picks up a new secret from the file given by `--environment-secret-file`.

For a runner that isn't polling, call its health endpoint:

```
GET /healthz
```

The same release added two fields there, `connected` and `last_error`, which show why a runner isn't polling. It also added low-memory signals on Linux: a log warning and two gauges in `/metrics`.